**Alias vs. pinned snapshot: where is this spelled out for Claude?**

*I've shipped on other LLM APIs for years. Before I hard-code `claude-opus-5` in our config, I want Anthropic's actual rules rather than my guesses.*

Read "Model IDs and versioning" in the Claude Platform docs. That page covers how model IDs, aliases, and pinned snapshots work for Claude models:

https://platform.claude.com/docs/en/about-claude/models/model-ids-and-versions

For your config, also check that the string matches your platform. Claude Opus 5 is `claude-opus-5` on the Claude API, Microsoft Foundry, Claude Platform on AWS, and Claude Models on Google Cloud (both Google managed and Anthropic managed). On Amazon Bedrock it is `anthropic.claude-opus-5`, and on Amazon Bedrock (bedrock-runtime) it is `global.anthropic.claude-opus-5`. Claude Opus 5 is a legacy model; the current Opus model is Claude Opus 5.6.